Suppose an agent built on Claude Managed Agents has to run shell commands and edit files in your own container, with the filesystem and the sandbox's outbound network traffic staying in your environment. The feature for this is a self-hosted sandbox, an environment created with `config.type: "self_hosted"`. Do not read it as fully local operation. Whatever a tool receives and returns still reaches Anthropic, since the model has to see those results. Two tools, `web_search` and `web_fetch`, also remain on Anthropic's servers no matter who hosts the sandbox.